A product manager at a logistics company keeps hitting a gap in the Model Context Protocol (MCP) but has no fix in mind. Her colleague, a protocol engineer, already has a design he wants to build. Both want to get involved and wonder where each of them belongs.

MCP organizes collaboration and contributions around two structures. Interest Groups identify and articulate problems that MCP should address, working through open discussions. That suits the product manager, who can describe the gap without offering a solution.

Working Groups develop concrete solutions and produce deliverables, such as implementations or Specification Enhancement Proposals (SEPs), the format for proposed changes to the MCP specification. That suits the engineer with a design in hand. MCP's Working and Interest Groups documentation explains how to create, join and facilitate both kinds of group.